**How do I get rid of an external key config in my organization? Nothing I've tried removes it.**

Use the Claude API's Delete External Key endpoint. Send a `DELETE` request with the key's ID in the path:

```
DELETE /v1/organizations/external_keys/{external_key_id}
```

That call deletes the external key config. One condition commonly gets in the way: the API rejects the request if any workspace still references the config. If your attempts keep failing, check whether one of your organization's workspaces is still pointing at that external key config, because the deletion can only go through once no workspace references it.